When a Zoom integration needs events with low latency and without an exposed endpoint, the partner-built Zoom plugin for Claude directs it to WebSockets on the server side. Two skills are combined for this: `zoom-rest-api` first, then `zoom-websockets`. The plugin's use-case guide on retrieving meeting details and subscribing to events numbers this option Pattern 2 among its five patterns.